**Q: I read somewhere that there's a `speed` setting for Claude. Was that a free toggle anyone could flip on any model?**

It was narrower than that at launch. The `speed` parameter belongs to fast mode, which Anthropic launched on February 7, 2026 in research preview for Claude Opus 4.6. Fast mode gave significantly faster generation of output tokens, up to 2.5x as fast, and it was billed at premium pricing rather than being free. Access at launch also went through a waitlist, so an account had to be admitted first. Treat 2.5x as the upper bound, and note that the speedup was described for output token generation specifically.